`auto_raise` describes an automatic raise on a member's own per-user limit in rows from List Effective Spend Limits (`GET /v1/organizations/spend_limits/effective`), the beta Claude API endpoint for Claude Enterprise organizations. When it is not `null`, it holds three fields:

```json
{
  "expires_at": "2019-12-27T18:11:19.117Z",
  "reverts_to": {
    "amount": "50000",
    "type": "amount"
  },
  "spend_limit_increase_request_id": "spend_limit_increase_request_id"
}
```

`expires_at` is an RFC 3339 datetime that can lie in the past, because the raised amount stays until Anthropic reverts it some time later.